**Q: I'm cutting noise in our plugin review queue and plan to drop `warn` results, since those are just warnings. We'd alert on `fail` only. Reasonable?**

That misses too much. For a Claude Enterprise Plugins API security inventory, flag a plugin when any of these holds:

- `reach` is `remote`, for example because it declares an MCP server or a CLI.
- `content_scan.assessment` is `warn`, `fail` or `unknown`.
- `content_scan.status` is `errored`.

A `warn` isn't always a mere warning. When someone in claude.ai allows a version whose scan failed, the API can report that scan as `warn`, and nothing in the response shows it was allowed. Drop `warn` only if you accept every failed scan that gets allowed there.